Instructions for Claude is an account-wide setting in Claude. It holds general instructions that Claude should consider when it writes its responses. Whatever a user enters in this setting is applied to all of that user's conversations with Claude, so its scope is the entire account and not one chat or one project.